A maintainer who uses Claude Code every day is tempted to check her edit to the download helper the quickest way, by running it on her laptop and seeing whether it finishes.

In claude-agent-sdk-python that shortcut is forbidden by the `verify` skill, under the heading "NEVER run the real installer". The reason is what `scripts/download_cli.py` does. It shells out to this command, and to its PowerShell equivalent:

```bash
curl https://claude.ai/install.sh | bash
```

Running it for real overwrites the `claude` binary on the developer's machine, which would replace the copy she works with. The skill therefore sets two rules: do not run `bash install.sh`, and do not invoke `download_cli.py` with `latest` or `stable`, in any case variant, against the real network. She tests against stub `curl`, `bash` and `powershell` executables instead.